Which photo should be first on an Etsy listing? A seller asking Claude that question, wanting a different main image, or needing alt text or image descriptions is covered by a single skill in the Bulk Photo & Video Upload for Etsy plugin. The skill picks the listing's main photo and writes alt text for its photos, and it is named main-photo-and-alt-text.